Brand.ai's Claude-powered brand management platform lowered what enterprise clients spend on brand compliance, the work of keeping content in line with a company's brand standards. According to Anthropic's case study on brand.ai, those costs fell from $5M per year to a small fraction of that amount. The case study adds that enterprise clients improved their brand consistency while making this cut, so the lower spending came together with a more consistent brand.